Decades of oral-history transcripts fill a town archive, and visitors to its website keep asking similar things about the old mill, the flood and the railway. Having an agent dig through the whole collection for each visitor is more than the archive's developer can afford.

The knowledge wiki quickstart for Claude Managed Agents (beta) addresses this pattern of one body of documents and many questions. Its code is at `managed-agents/knowledge-wiki` in the `anthropics/claude-quickstarts` GitHub repository.

The approach has two phases. The document corpus, here the transcripts, is distilled a single time into a knowledge wiki. Repeated questions are then answered from that wiki at a fraction of the cost. For the archive, distillation happens once, and each later question about the mill or the flood draws on the wiki.